**Q: Which Zoom endpoints do I call to pull data on a finished meeting, including who attended?**

The Reports pattern in the Zoom plugin for Claude (anthropics/knowledge-work-plugins) uses three REST endpoints under `https://api.zoom.us/v2`. Each is a GET request sent with a Bearer access token.

- `/meetings/{meetingId}` returns meeting metadata.
- `/past_meetings/{meetingId}` returns past meeting details.
- `/report/meetings/{meetingId}/participants` returns the detailed participant report.

For attendance, use the third endpoint and read the list from `response.data.participants`:

```javascript
async function getParticipantsList(meetingId) {
  const token = await getAccessToken();
  
  const response = await axios.get(
    `https://api.zoom.us/v2/report/meetings/${meetingId}/participants`,
    { headers: { 'Authorization': `Bearer ${token}` } }
  );
  
  return response.data.participants;
}
```

The plugin's sample functions for the other two endpoints have the same shape but return `response.data` whole.